**Before and After: Anthropic's Support-Ticket Prompt Compared**

For developers integrating Claude into their apps, Anthropic's coding solutions page (claude.com/solutions/coding) promises faster delivery of production-grade solutions. It lists the API for customizing how Claude fits into a solution, the Workbench for improving and evaluating prompts, and rich docs and tooling that, in Anthropic's words, can "turn anyone into an AI developer." Alongside this, the page shows one prompt before and after improvement.

The original prompt reads:

```
Classify all customer support tickets into the most relevant category. Here is the list of categories to choose from: {{CATEGORY_LIST}} Here is the content of the support ticket: {{TICKET_CONTENT}}
```

`{{CATEGORY_LIST}}` and `{{TICKET_CONTENT}}` are template variables. Once the user asks for a rationale for the classification, the prompt becomes longer and more structured.

| Aspect | Original | Improved |
|---|---|---|
| Role | None | An AI assistant specialized in classifying customer support tickets |
| Inputs | Variables inline in the text | Wrapped in `<category_list>` and `<ticket_content>` XML tags |
| Procedure | One instruction to classify | A list of steps to follow |
| Response format | Unspecified | A defined structure |

That structure places reasoning ahead of the answer. First, a `<classification_analysis>` section quotes the ticket's most relevant parts, relates every category to the ticket, argues for and against each one and ranks the top 3. A `<classification>` block follows, holding the chosen category in `<category>` and a concise summary of the reasons in `<reasoning>`.